To get a Linux machine ready for raw audio with Zoom's Video SDK, a developer has to install the audio software that the SDK relies on. The Zoom plugin's video-sdk skill, in the anthropics/knowledge-work-plugins GitHub repository, does this through `apt`, updating first and installing second:

```bash
sudo apt update
sudo apt install -y pulseaudio
```

The package that ends up on the machine is PulseAudio.